**Q: After several rounds I finally have Claude planning my week the way I like. Do I have to re-explain all of it next Monday?**

No, save the refined workflow as a Skill. A Skill teaches Claude to complete a task the same way you do: searching the right sources, including the right information and styling, and saving the result in the correct format. Once your weekly-planning workflow is saved as a custom Skill, Claude can complete the task automatically in any chat. Yours might capture searching the Outlook calendar and inbox, listing attendees for each meeting, and producing a compact document in Arial.